**One skill from CrowdSec installation to fail2ban migration**

Operating CrowdSec involves more than a first install. An operator also upgrades it, manages hub collections, deploys bouncers, sets up WAF/AppSec, enrolls in the CrowdSec Console, handles LAPI/CAPI connectivity and may migrate from fail2ban. These tasks, along with the `cscli` tool, fall within a single Claude marketplace plugin that covers the full operational lifecycle: the CrowdSec skill for Claude.